An engineering manager was asked to approve Claude for building an internal app on the CrowdStrike Falcon platform. He wanted to know what happens between the moment someone types a request and the moment the app goes live, including whether anything gets checked on the way.

With the CrowdStrike Falcon Foundry plugin, the sequence has five steps. First, Claude breaks the described app into capabilities. It then scaffolds each capability with the Foundry CLI, the command-line tool for Foundry. Implementation of each piece is delegated to the appropriate one of the plugin's specialized skills. Next, Claude validates the app's manifest. The final step is deployment to the Falcon console. The manager should note that the process ends in a deployment, and that the manifest check comes before it.